**Q: For EFS platform approval I was about to send Anthropic our project IDs. A colleague says that's the wrong identifier. Is it?**

Your colleague is right: the Anthropic account team wants project numbers. Look one up for each project that will call Claude with Enterprise Frontier Safeguards (EFS):

```bash
gcloud projects describe PROJECT_ID --format='value(projectNumber)'
```

Along with the numbers, give them your organization's name and say whether you'll use your own encryption key. The account team is who approves you as an EFS platform on Claude models on Google Cloud (Google managed), and you should have linked your projects before asking. When they prompt you, accept the EFS terms for customer use. EFS is in beta, which Google Cloud calls Preview.